Amara looks after DNS and certificates at a hotel group. A teammate asked what address developers will point Claude Code at once the internal gateway is running, and who supplies the certificate for it.

The AWS example deployment of Claude apps gateway lists a TLS hostname as a prerequisite, since the gateway is a private HTTPS endpoint. Typically the hostname is an internal DNS name in a Route 53 private hosted zone, pointing at the internal Application Load Balancer. Amara also needs an ACM (AWS Certificate Manager) certificate for that name. It can be imported, or it can be issued by AWS Private CA.

The same hostname fills `<gateway-host>` in the OIDC redirect URI, `https://<gateway-host>/oauth/callback`, so whoever configures the identity provider will need the name she picks.